**Q: What does `fable` in `inferenceModels` resolve to? Requests through our gateway are failing.**

In third-party (3P) deployments, Claude Desktop v4.23118.1 (2026-11-09) changed the `fable` entry in the `inferenceModels` model list to request the newest Fable model. The exception is a gateway whose `/v1/models` has an ID `fable` or a model tagged Fable. If yours has neither and doesn't serve the newest Fable model, requests can fail, which fits what you are seeing.

To pick a specific model, keep the `fable` entry in the list. Then add another entry that has the model's exact ID and has `anthropicFamilyTier` set to `fable`.